**Migrating to Claude Enterprise when work locations are unknown**

An administrator may not know where users keep their work, or may know of folders that won't be approved. For Claude Desktop's move from a cloud provider to Claude Enterprise, the approach is to deploy no folder list until a computer's users are done migrating. The cost is that the key restricts nothing in Claude Enterprise meanwhile and the command sandbox in Code sessions isn't switched on by it. Users then relocate their work to a folder that will be listed and attach it. After that, the administrator adds `allowedWorkspaceFolders`, and sessions on that computer open without unlisted folders.